**`cache_read_input_tokens` at 100,000: a worked example**

`cache_read_input_tokens` shows 100,000 when a Claude API request retrieves that many tokens from the prompt cache. Suppose the same request caches nothing new and ends with a 50-token user message placed after the cache breakpoint. The usage fields then read:

- `cache_read_input_tokens`: 100,000
- `cache_creation_input_tokens`: 0
- `input_tokens`: 50

Adding the three values gives 100,050 input tokens processed in total.